An administrator, Helen, reviews the skills her developers install in Claude Code. Some skills contain shell commands that are injected and run while the skill is loading. Reading every skill in advance takes too long, and she wants a checkpoint at the moment such a command is about to run.

The `PreSkillShellCommand` hook event gives her one. Hooks are user-defined handlers that Claude Code executes automatically at specific lifecycle points. `PreSkillShellCommand` is a standalone blocking event: it fires before a skill's injected shell command runs, while the skill is loading, and it can block the command.

Helen attaches a handler to this event. Claude Code passes it JSON context about the event, on stdin for a command hook or as the POST request body for an HTTP hook. The handler compares the input with her rules and returns a blocking decision when a command breaks them.